Match recaps for amateur football clubs generate normally, but a new "player of the week" blurb fails with 403 `linked_billing_required`. The developer wrote that call quickly and named no club to charge.

This code, from linked billing in Claude Platform OAuth (beta), means Anthropic has limited the developer's organization to billing customers. The organization can't pay for Claude API requests itself, so resending with `bill_to: "self"` won't work. The first cause to check is a request that bills no customer. It must either use a customer's access token or set this in the request:

```json
"billing_policy": { "bill_to": "user_profile" }
```

With that setting, put the club's user profile ID in the `anthropic-user-profile-id` header. Requests that send `billing_policy` also need the beta header `user-profiles-billing-2026-10-01`. A request with the club's access token doesn't need the profile header.